**Where does the Java SDK keep message batches?**

A developer looking for batch processing in the Anthropic Java SDK should start under messages. Message batches are grouped one level below the namespace that creates individual messages: where a single request goes through `client.messages().create(params)`, batch work goes through `client.messages().batches()`. In both expressions `client` is an `AnthropicClient`, for example one built with `AnthropicOkHttpClient.fromEnv()`.

```java
AnthropicClient client = AnthropicOkHttpClient.fromEnv();

var batches = client.messages().batches();
```